A sales team's reporting tool uses the Claude API to pull deal records, work out quarterly growth and return a table. Prompt A scores 74% and prompt B scores 61%, and the developer's manager asks what exactly B gets wrong. The results cannot say.

Each case bundles three capabilities: retrieval, reasoning and formatting. Such a case shows 0 whenever any one of them breaks, so a missed record, a bad calculation and a misplaced column all look identical. Bundled cases are fine for a headline number. They cannot explain why variants differ.

When diagnosis matters, the design to use is one capability per case. The developer writes cases that only check whether the right records were fetched, cases that supply the records and check the growth figure, and cases that supply the figures and check the table layout.